On Monday, Rafael reviewed the priority list of teams for Claude Code settings at his engineering consultancy. A scheduled job will turn on per-team settings on Friday, and he wants it to go ahead only if nobody has shuffled the list in between.

A conditional switch in the Claude Code Managed Settings API (beta, Claude Enterprise organizations only) does this. The job sends the new `mode` to `POST /v1/organizations/claude_code/managed_settings/configuration` together with the current `rbac_group_order` (the RBAC Groups with settings, highest precedence first) and `rbac_group_order_version` from Monday's read:

```json
{
  "mode": {"type": "rbac_groups"},
  "rbac_group_order": ["rbac_group_012rppKaSVsmTo6NqRDXQXNF"],
  "rbac_group_order_version": "<version from Monday's read>"
}
```

If the order has changed since that read, the request returns `409`, and Rafael can read it again before retrying. The job needs the header `anthropic-beta: ce-claude-code-managed-settings-2026-10-06`.